**Q: I switched my Claude Managed Agents environment to `limited` networking, and now page fetches fail and searches come back empty. Isn't that setting only for the sandbox?**

It reaches the web tools too. Under `limited` networking, the environment's `allowed_hosts` list also governs `web_fetch` and `web_search`, the web tools in `agent_toolset_20260401`, even though both run on Anthropic's servers. Each tool reacts in its own way. `web_fetch` returns an error result when the URL's host doesn't match `allowed_hosts`, and `web_search` leaves out results from unmatched hosts. If `allowed_hosts` lists no hosts at all, neither tool returns a page or a search result, which matches your symptoms. Add the hosts that the agent needs to `allowed_hosts`, keeping in mind that those hosts also become open to the sandbox.